**How an Owner turns on artifacts when the organization has ZDR for Claude Code**

These steps apply to a Claude Enterprise organization that has Zero Data Retention (ZDR) for Claude Code. According to Anthropic's Claude changelog, artifacts were once unavailable to such organizations and can now be enabled for chat and for Claude Cowork on desktop.

1. **Confirm who will make the change.** Enabling artifacts is a task for an Owner of the organization. Until an Owner acts, the feature stays off.

2. **Review the organization's data policies before touching the setting.** ZDR for Claude Code does not extend to artifacts. For that reason, Anthropic's advice is to check first that artifacts fit the data policies the organization follows. This review belongs ahead of the next step, not after it.

3. **Turn the setting on.** If the review finds that artifacts are a fit, the Owner goes to Organization settings > Artifacts and turns them on there.

4. **Use artifacts in the supported places.** With the setting on, the organization can work with artifacts in chat and in Claude Cowork on desktop.

An Owner who decides at step 2 that artifacts do not fit has nothing to change, because off is the state in which artifacts start for these organizations.